A developer working on a warehouse inventory web page gets a 401 each time the page calls Claude from the browser. The same key works from his server. He has already replaced the key once, with no change.

The error message identifies the cause. When organization or workspace settings block a browser request, the Claude API returns a 401 `authentication_error` even though the credential is valid, and the message begins:

```
CORS requests are not allowed for this Organization
```

CORS refers to cross-origin requests, which is what direct browser calls are. Settings that cause the block include Legacy zero data retention (Legacy ZDR) and HIPAA readiness. Sending `anthropic-dangerous-direct-browser-access: true` doesn't lift it, and no Claude Console setting overrides it. Replacing the key can't help either. He should have the page call his back end, which holds the key and makes a new request to the Claude API.